Picking a workspace's storage and key goes together with switching the feature on for that workspace. An administrator working in Claude Models on Google Cloud (Anthropic managed) takes these actions, and so does one working in Claude Platform on AWS. On either platform, they make up the setup of Enterprise Frontier Safeguards (EFS), Anthropic's beta offering that includes customer-owned storage in a bucket in your own cloud account.